**Changing a single property of a built-in model**

An operator of a self-hosted Claude Managed Agents server can alter one property of a catalog model, such as its `max_tokens`, without restating the others, because omitted fields of a model in the built-in catalog stay at their built-in values. The same mechanism adds models that the catalog lacks. Entries go under the model's ID in `models.settings`, which is unset by default and cannot be supplied through an environment variable, only through the settings file.